**Where contact-actions places its value**

The Common Room plugin's contact-actions skill describes its own value as the audience, meaning who qualifies and who must be left out, together with matching the action to the signal. It treats the action itself as one step and ends every run with results per contact. A different skill covers small personalized sends: when a seller has one to ten named contacts and wants personalized messages, compose-outreach drafts them first and then enrolls the contacts.